**How to clear Safety Cases before changing a Case bucket**

Moving a workspace to different storage under Enterprise Frontier Safeguards (beta) has an ordering requirement. The Case bucket holds Safety Cases, which are Anthropic's requests to investigate messages, along with the response files that your team writes back. If you change or remove the Case bucket or the safety data bucket while Safety Cases are open, Anthropic might not read your response. Work through these steps first.

1. **Respond to every open Safety Case.** Write each response to `review-responses/<case_id>.json`. In Google Cloud Storage, the path is `<organization ID>/review-responses/<case_id>.json`.
2. **Wait for each one to close.** Read its file under `review-cases/` until `status.type` is `closed`.
3. **Sort the closed files by `status.reason`:**

| What the file shows | What it tells you |
| --- | --- |
| `status.reason.type` is `responded` | Anthropic has received your response. |
| `status.reason` is `null` | The file doesn't settle the question. Anthropic can have your response and still show `null`. |

4. **Resolve the `null` entries.** On Claude Platform, read each of those Safety Cases through the Safety Cases API, which gives a reason every time.
5. **Don't upload again to be safe.** Writing a second response for a closed Safety Case has no effect. Anthropic disregards any response file written after the close, and the Safety Case doesn't return to `open`.
6. **Change or remove the bucket** once none of the workspace's Safety Cases remains open.